**Q: I'm building an inventory of keys for our org services from the Compliance API. What does the event for a newly made service key contain?**

`GET /v1/compliance/activities` returns a `service_key_created` activity whenever a new org service key is created. Three fields specific to this type are required:

- `key_name` is the key's human-readable name.
- `service_name` is the service the key belongs to.
- `is_service_created` is a boolean telling you whether the org service was implicitly created in the same request.

Two more are optional: `scopes`, an array of the scopes granted to the key, and `service_key_id`, the new key's ID, which can also be `null`. Your inventory should allow for records without a key ID or scope list.